On Monday morning, Olivia, an operations lead at a hotel group, notices that a stored check-in note reads differently than it did last week. She wants to know when it changed and who changed it.

The note is an `anthropic_beta_memory` resource in the Anthropic Terraform provider, a text document at a path inside a memory store. Two read-only timestamps, both in RFC 3339 format, cover the timing: `created_at` gives when the memory was created, and `updated_at` gives when it was last changed. Finding the person takes one more step. The resource's `memory_version_id` (`memver_...`) identifies the memory version that holds the current content, and the `created_by` field on that memory version shows who made the change. Olivia looks up that version and reads `created_by`.